**I've run plenty of user research, and I care more about groups than individuals. Does august suggest any prompts for that in Claude?**

It suggests two. The august connector's listing offers "Run a focus group on our new onboarding flow and show me where the segments disagree" as a starter prompt for a focus group. For a survey, it offers "Survey trial users on the one feature they went looking for and could not find". In both cases the respondents are digital twins, the stand-ins for your users that august builds from your own data. The first prompt asks for differences between segments on an onboarding flow, and the second puts one question to trial users as a group.